A support engineer at a small software shop has a customer's error report and wants everything Sentry recorded about that one failure, not just its title. The Sentry API reference in the sentry-api skill of Anthropic's claude-tag-plugins repository lists two project-level ways to read events. `GET /api/0/projects/{org}/{project}/events/` is the raw event stream and takes the parameter `full=true`. For a single event, she adds the event ID, a 32-hex-character string, to the path:

```
GET ${SENTRY_URL}/api/0/projects/acme/backend/events/{event_id}/
Authorization: Bearer ${SENTRY_TOKEN}
```

Here `acme` and `backend` are the organization and project slugs. The response is the event's full payload: `entries[]`, which covers the exception, breadcrumbs, request and threads, together with `tags`, `contexts` and `sdk`.